**Before I add the Markdown to Word plugin to Claude, I'd like to know what comes in the package. What are its parts, and does any of it talk to an outside address?**

The listing for Markdown to Word, made by Pagespool, shows two items under "What's included." One is called Pagespool for Pandoc, and it does connect to an outside address: api.pagespool.com. The other is named `markdown-to-word`, and its description says to use it when someone wants text as an editable Word document (.docx) or as an EPUB book for an e-reader. Of the two, Pagespool for Pandoc is the one listed with a connection.